To store a PDF with Anthropic from Python and obtain an ID for later Claude requests, open it with mode `"rb"` and group three values into a tuple: name, binary file object, MIME type.

```python
uploaded = client.files.upload(
    file=("document.pdf", open("/path/to/document.pdf", "rb"), "application/pdf"),
)
file_id = uploaded.id
```

That call is the Files API upload method of the Python SDK, and `uploaded.id` is the value to keep.